# Four misconceptions about choosing a model for the Claude advisor tool

The advisor tool (beta header `advisor-tool-2026-03-01`) pairs an executor, which carries out the task, with an advisor that it consults for strategic guidance. Guessing valid pairs from model names leads to these errors.

**"A Sonnet model can never advise an Opus model."** Claude Opus 4.8 and Claude Opus 4.7 executors accept Sonnet 5.6 and Sonnet 5.5. They also accept Opus 5.6, 5.5, 5, 4.8 (`claude-opus-4-8`) and 4.7 (`claude-opus-4-7`), and the 5.2, 5.1 and 5 versions of Mythos and Fable. Sonnet 5, Haiku 5.5 and Opus 4.6 fall outside their list.

**"Haiku is too small to advise Opus."** A Claude Opus 4.6 executor takes Haiku 5.5 as its advisor. Its other options are Sonnet 5.6, 5.5 and 5, Opus 5.6, 5.5, 5, 4.8, 4.7 and 4.6 (`claude-opus-4-6`), and the six Mythos and Fable models. Sonnet 4.6 cannot advise it.

**"Fable and Mythos executors never accept Opus."** Claude Fable 5 and Claude Mythos 5 do. They share one nine-model list with Claude Opus 5.6, Opus 5.5 and Opus 5: Mythos 5.2, Fable 5.2, Mythos 5.1, Fable 5.1, Mythos 5, Fable 5, Opus 5.6, Opus 5.5 and Opus 5.

**"Any advisor as capable as the executor qualifies."** The general rule has a second condition: the advisor must also be at least as capable as Claude Sonnet 4.6. The accepted set is defined separately for each executor, so confirm a pair against that executor's list.